An HTTP 400 response on every model, with no exceptions, is what a Claude Messages API caller gets on API version `2026-10-21` or later after sending one of three parameters. Those parameters are `temperature`, `top_p` and `top_k`, and a single one is enough. Older API versions aren't a safe harbor. There, a request addressed to Claude Mythos Preview or to a Claude 4.7 or later model can fail with the same 400 status if it carries any of them.